# Spec: a helper for registering customer buckets, and the step it leaves to the Console

**Goal.** Give our Organization Admins one Python function that registers a customer-held bucket for Enterprise Frontier Safeguards (EFS) on Claude Platform, for either Amazon S3 or Google Cloud Storage.

**Call.** The helper wraps `POST /v1/organizations/external_storage`, part of the same Admin API steps used for customer-owned storage. It authenticates with the credential for storage requests, never the onboarding credential.

```python
client = anthropic.Anthropic()

def register(name, profile_id, provider_config):
    storage = client.beta.organization.external_storage.create(
        display_name=name,
        user_profile_id=profile_id,
        provider_config=provider_config,
    )
    return storage.id, storage.status.type

register(
    "Example Co retention",
    "uprof_011CZkZCu8hGbp5mYRQgUmz9",
    {
        "type": "aws",
        "account_id": "444455556666",
        "bucket_name": "exampleco-claude-retention",
        "region": "us-east-1",
    },
)
```

**Required argument.** `profile_id` has no default. The customer's user profile ID can't be added after the bucket is connected, and a bucket lacking it can receive other customers' data.

**Two clouds, one request.** For Cloud Storage, callers pass the `gcp` `provider_config` used to register a Cloud Storage bucket in place of the `aws` one. The rest of the request, `user_profile_id` included, is unchanged.

**Manual step.** The customer's materials come from the Claude Console even after an API registration. An admin fetches the setup file and its commands for S3, or, for Cloud Storage, the Terraform file and two `terraform` commands carrying the user profile ID, and sends them to the customer.

**Future rewrites.** Field names shift by SDK language. `user_profile_id` becomes `userProfileId` in Java, `userProfileID` in PHP, and `UserProfileID` in C# and Go. `provider_config` becomes `providerConfig` in Java and PHP, and `ProviderConfig` in C# and Go.